**Slow replies and jobs nobody asked for**

Over a couple of weeks, Kwame notices something about his Claude Code sessions on a library-catalog website. No single reply looks wrong, yet a one-line date fix takes a long while, comes with lengthy deliberation, and ends with a list of extra tasks he never assigned.

These are the signs of an effort level set too high. Effort is the Claude Code setting that tells the model how many resources to spend. A high level says, in effect, that the request is really complex and difficult, and the model treats the work that way. It uses more tokens than necessary, takes longer to respond, and shows a pattern of overthinking or finding more tasks than it was given. The excess may not be noticeable on every prompt, which is why Kwame saw it only over time.

Running `/effort auto` resets him to the model's default level.